**Q: Zoom Video SDK on macOS: listeners before or after joining?**

Before. The Video SDK macOS 5-Minute Preflight Runbook, which ships in the partner-built Zoom plugin for Claude, places listener registration in the very first step of its lifecycle order:

1. Initialize the SDK client/context and register event listeners.
2. Generate or fetch the session token from the backend.
3. Join the session and establish media streams.
4. Handle participant, media and control events during the active session.

In this order the listeners are registered ahead of the token request and two steps ahead of the join. The runbook's decision tree names a listener binding or order issue as one possible cause when media state is stuck.